Analyzing sales calls against a methodology, whether a defined one or a custom one, is the job of an automated system that a Claude customer case study calls a first of its kind. MEDDIC is one methodology that it can measure calls against. The feature runs on Claude and is the automated sales playbook monitoring system built by tl;dv, the meeting intelligence company.